A freelance grant writer is comparing add-ons for Claude and keeps a short note on each. For the one that handles funding searches, she wants to record exactly which tools come with it.

The Granted plugin, listed in the Claude marketplace, provides five tools:

- `search_grants`
- `get_grant`
- `search_funders`
- `get_funder`
- `get_past_winners`

Two names refer to grants, two refer to funders and one refers to past winners. The listing gives the names without individual descriptions, but it does describe three capabilities for the plugin as a whole. These are natural-language search of federal, state and private foundation grants, research on 133,000 US foundations with IRS 990 financials and key officers, and analysis of 7 million federal award records. The writer can copy the five names into her note and mark those capabilities as the listing's claims.